A startup's technical cofounder is choosing testing tools for six engineers who do not agree on a coding assistant. He wants to know whether one integration will fit their test framework, their build pipeline and their mix of assistants.

TestDino Plugins lists three supported integrations:

- Playwright
- GitHub Actions / CI/CD pipelines
- MCP-compatible AI agents (Claude Code, Cursor, Codex)

An MCP-compatible agent is one that can connect to an MCP server; here that is the TestDino MCP server, which gives agents access to the team's test data. If his engineers write Playwright tests, run them in GitHub Actions and split among Claude Code, Cursor and Codex, every part of their setup appears on the list. TestDino's compatibility table gives the agent requirement as any MCP-compatible client.